**Q: If I set `betas` on `anthropic_beta_bedrock_memory`, I don't need to list `managed-agents-2026-04-01` myself, do I? And what if the API later rejects one of my values?**

You don't need to list it, because `managed-agents-2026-04-01` is always sent. On this memory resource in the Anthropic Terraform provider, the optional `betas` list of strings holds values to send in the `anthropic-beta` header in addition to that one and to the provider's own `betas`.

Changing only this list updates the resource in place. If the API stops accepting a value, correct the list and then run:

```shell
terraform apply -refresh=false
```